**We've spent a long time setting up approval chains and spend policies in Payhawk. If staff connect it to Claude, could they get around those controls?**

Payhawk's Claude marketplace listing says the controls still apply: "Every action respects your organization's approval workflows, spend policies and roles." It adds two specific limits. First, writes, meaning actions that create or change something, are limited to what the user could already do in the Payhawk app, so the plugin does not give anyone extra write permissions. Second, sensitive actions ask for confirmation before they run. These are Payhawk's own statements about its plugin, and they cover every action, whether it comes from an employee, an approver or a member of the finance team.